# Code review: a first draft of a custom Claude skill

A teammate submits a custom skill, a directory with a `skill.md` file for Claude to follow, meant to chart weekly sales. It will run as an API Skill. (Skills are also available in beta for Claude Code users and for all API users using the code execution tool.) The draft arrived complete and untested, with this Python script attached:

```python
import pandas
import matplotlib

SALES_API_KEY = "abc123-example-key"
```

**Blocker: hardcoded key.** Sensitive information such as API keys and passwords must not be written into a skill. For access to an external service like the sales system, use an appropriate MCP (Model Context Protocol) connection.

**Blocker: dependencies unchecked.** API Skills can't install additional packages at runtime, so pandas and matplotlib, like every dependency, have to be pre-installed in the container. Claude and Claude Code differ here: they can install packages from Python PyPI and JavaScript npm when loading skills.

**Comment: the script approach is valid but early.** Advanced skills can attach executable code files to `skill.md` so that Claude can run code, and Anthropic's document skills use Python with pandas, numpy and matplotlib alongside JavaScript/Node.js, file-editing packages and visualization tools. Scripts still call for caution. Begin with basic Markdown instructions and add complex scripts later.

**Comment: no examples.** Put example inputs and outputs in `skill.md`, such as a sample sales table and the summary expected from it, so Claude understands what success looks like.

**Comment: process.** Resubmit in smaller steps and test after each significant change.